Lukka is a digital-asset data company that serves institutional clients. Its connector in the Claude marketplace, Lukka Prediction Markets Data MCP, exposes the same prediction market data that is behind Lukka's commercial products, according to the connector's listing. Access through the connector is read-only.